Session runtime is charged in addition to tokens in the list cost of Claude Managed Agents sessions, which is how Anthropic priced runs of its internal defect-search benchmark. The token portion reflects prompt caching, and the cache duration changes it: writing to the cache with the 1-hour duration is more expensive than writing with the 5-minute duration. Five Claude Opus 5.5 runs at `high` effort partly used the 1-hour duration, so Anthropic priced them only from token counts at 5-minute cache prices.